**Using Claude to grade legal summaries against a rubric**

*Can a model grade my summaries, or is that only a job for overlap scores and people?*

A model can do it, and the method is called LLM-based grading. You use a large language model (LLM) such as Claude to evaluate the quality of generated summaries against a scoring rubric, which is a written set of criteria for judging each output.

The rubric is yours to tailor to your specific needs. It can assess key factors such as accuracy, completeness and coherence. For sublease agreements summarized through the Claude API, for example, the completeness criterion could check whether each detail you asked the prompt to extract appears in the summary. LLM-based grading is one candidate metric alongside ROUGE, BLEU, contextual embedding similarity and human evaluation.